**Names a user-configured MCP server can't take in Claude Code**

When naming your own MCP server in Claude Code, two names are off limits as of version 2.1.205, released July 8, 2026. That release blocked user-configured servers from registering under them, ahead of a rename of the Claude Desktop pane. The reserved pair was "Claude Preview" and the newly added "Claude Browser".